**`gateway_auth_header`**

`gateway_auth_header` controls how the Claude Office add-in sends its token to an LLM gateway. By default the header is `x-api-key: <token>`, which LiteLLM, Portkey and Kong accept out of the box. Setting `gateway_auth_header=authorization` suits gateways that expect `Authorization: Bearer <token>`, which is common for custom or enterprise gateways. An admin who is unsure runs the setup's smoke test with `x-api-key` first. A 401 with "no Authorization header" in the gateway logs means `authorization` is needed.